To forecast spending on a contract summarizer for a real estate brokerage, a developer multiplied expected tokens by the base rate, then subtracted a flat percentage for "reused prompts and bulk jobs." The flat percentage was a guess.

Both of the savings she was approximating have published figures. The full price list on the Claude Platform Pricing page, https://platform.claude.com/docs/en/about-claude/pricing, includes batch discounts and prompt caching rates. Batch API requests are 50% off. Prompt caching has no single cache read figure that holds for every model: reads cost 10% of the base input price, except 2.5% on Claude Fable 5.2, Claude Mythos 5.2, Claude Fable 5.1, and Claude Mythos 5.1, and 5% on Claude Opus 5.6, Claude Opus 5.5, Claude Sonnet 5.6, and Claude Sonnet 5.5. She drops the guess and looks up the rates for her chosen model on the Pricing page.